# Briefing: numbers and claims an owner has to stand behind

**Subject.** The ad-manager skill in Anthropic's Small Business plugin, and how its gotchas reference file treats statements that a business owner ends up answering for.

**Return figures.** Owners carry campaign ROI (return on investment) numbers to lenders and partners, which is one reason the skill rejects a single confident figure as fiction. The ad platform and the owner's CRM, where leads and closed jobs are recorded, measure different things and always disagree, so an exact ROI per campaign does not exist. The file's "good" report, with sample data, shows both sides:

```
Paid social — Spring Tune-Up, USD 1,840 spent
  Platform reports 34 conversions
  CRM shows       19 leads tagged to it, 6 closed, USD 9,400 in jobs
  By the CRM      5.1x return, USD 307 per closed job
```

It goes on to explain that the platform's count would look better since it includes people who saw the ad and phoned later without clicking. The number to steer by is the CRM's, as the conservative one and the one linked to money collected.

**Ad copy.** An ad is a public promise, and the owner is legally responsible for it. The file's "bad" headline, "100% Satisfaction Guaranteed — Same-Day Service, Always", contains a guarantee and a same-day promise that the owner never made. Its "good" headline is "USD 89 AC Tune-Up Before the First Hot Week". The skill tells Claude to write only what the owner offers and, where a stronger claim would help, to ask whether it is true.

**Blanket approvals.** An owner may respond to a set of changes with "just do all of it." The skill then has Claude restate the total dollar impact in one line, which in its example covers dollars saved, dollars added, monthly net and number of changes, and obtain a yes on that specific number.